The base URL for the beta Safety Cases API on Claude Platform on AWS can be that of any region, since each region's base URL returns the Safety Cases of every region. It replaces `https://api.anthropic.com`, the address that Claude API samples use. Requests authenticate with AWS credentials in place of Claude API credentials, and the `anthropic-workspace-id` header is not needed.